A patent-landscape research tool drowns Claude in fetched pages, so its developer sketches a plan: add a sandbox to every request and prompt Claude to trim the results there.

The web search and web fetch tools on the Claude API already do this through dynamic filtering. Claude filters results inside the code execution environment before they reach the context window. When dynamic filtering runs, the API provisions the code execution it needs for that request automatically, so the developer does not add the code execution tool for this purpose.

A version rule applies. The current web tools, `web_search_20260209`, `web_fetch_20260209` and later, require `code_execution_20260120` or later as their code execution version, so `code_execution_20250825` doesn't meet the requirement. With one of those web tools in the request, code execution adds no charge beyond standard token costs.